Claude Haiku 5.5 fits content moderation workloads in which spending has to stay low. As a smaller model in the Claude family, it is cost-effective, which makes it an excellent choice whenever costs are a concern. The decision depends on the size of the data: the amount of user-generated content that an application sends to the Claude API for review should be weighed before a model is selected. In Anthropic's estimate for 1 billion posts per month, Claude Haiku 5.5 comes to $3,610 USD, although actual costs might differ.